# Worked example: disposing of the old settings folder after a swap

Priya administers a Linux host named `build01` that people reach through Claude Desktop SSH remote sessions. A user got the card `Couldn't start Claude Code on build01`, and its details mentioned the owner of the settings folder. That meant another account may have been able to alter `/etc/claude-desktop-ssh`, so the remedy was a replacement folder. Priya read the warning about lost turns, which covers this repair, built `/etc/claude-desktop-ssh.new` as root in a terminal on the host, and swapped:

```bash
test -d /etc/claude-desktop-ssh.new &&
mv -fT /etc/claude-desktop-ssh /etc/claude-desktop-ssh.old &&
mv -fT /etc/claude-desktop-ssh.new /etc/claude-desktop-ssh && echo swapped
```

It printed `swapped`. One container had the folder mounted into it, so she restarted that container. The previous folder now sat at `/etc/claude-desktop-ssh.old`.

Still as root, she checked what it was:

```bash
ls -ld /etc/claude-desktop-ssh.old
```

Had the listing shown a link, `rm /etc/claude-desktop-ssh.old`, typed without a trailing slash, would have finished the job. It showed a folder, so she shut other accounts out of it:

```bash
[ ! -L /etc/claude-desktop-ssh.old ] && chown root:root /etc/claude-desktop-ssh.old && chmod 0700 /etc/claude-desktop-ssh.old
```

Next she looked for mounts:

```bash
grep ' /etc/claude-desktop-ssh\.old' /proc/self/mountinfo
```

One line appeared, and she unmounted it, since deleting the folder would otherwise have emptied that mount.

The deletion itself waited on two conditions: that she no longer needed the folder, and that the host had restarted. After the next restart she ran:

```bash
rm -rf -- /etc/claude-desktop-ssh.old
```